Before asking a lender for money to open a second location, a bakery owner needs a forecast of revenue and costs. Her sales history is in a Google spreadsheet, and some current figures sit in other systems. She wonders whether an assistant can help inside the spreadsheet itself.

Claude for Google Sheets is the part of Claude for Google Workspace, a beta add-on, that works there. It does three things that match her situation. It builds financial models, which is what the forecast requires. It analyzes data, such as the sales history she already keeps. It also pulls in live numbers from the user's data sources. In Sheets, Claude's edits appear as highlighted cells that she can look over before accepting them. She opens it from the spreadsheet's Extensions menu by choosing Claude and then Open Claude.